**We're building a contract-drafting tool, and nearly every prospect says they already run their own Claude organization. Our Claude bill grows with each signup. What's the fit here?**

Your situation is the one that Linked billing is meant for. This beta feature of Claude Platform OAuth fits products whose users are mostly Claude Platform customers with their own Claude organization, and it lets those customers pay for the Claude usage inside your product from that organization.

Check one prerequisite on your side first: you can offer Linked billing only if your own organization pays Anthropic directly, either with prepaid credits or through invoiced billing. Also keep in mind that Claude Platform OAuth is prerelease software that can change during the beta and might not be suitable for production use.